Notes, folders and documents in Filevine each have matching entries in one Claude plugin's tool list. Notes are covered by `get_fv_app_Notes`. The folder names are `get_fv_app_Folders_list`, `get_fv_app_Folders_children`, `get_fv_app_Folders` and `get_fv_app_Folders_2`, while the document names are `get_fv_app_Documents`, `get_fv_app_Documents_2`, `get_fv_app_DocumentSeries` and `get_fv_app_DocumentSearch`. The list is that of the Filevine API Connector, the Filevine integration in the Claude marketplace.